Onboarding a new hire to a tax-preparation assistant that accounting firms connect their organizations to, a tech lead wants a short answer to one question: what does the company's invoiced account with Anthropic actually change about the app?

For Linked billing, part of Claude Platform OAuth in beta, invoiced billing means Anthropic invoices the organization for API usage and it buys no prepaid credits. During testing nothing changes: only listed test users can link, each with a monthly cap of $50 USD or less. After testing, three areas differ:

* **Publishing:** no Anthropic review, so the app is live once published.
* **Requirements:** no domain proof, no homepage and no redirect URI rule, though client authentication must be set up first.
* **Live changes:** they save on **Save changes** or on a logo upload or removal, with no domain check, confirmation or review.